Resolving or reassigning a Sentry issue is something the fixing agent cannot do on its own, because it is given only Sentry's read tools plus Seer (Sentry's root cause analysis). Its network reach is narrow as well: web tools are disabled, and egress is blocked for every destination other than GitHub, package registries and the Sentry MCP server. These limits make up the "No route out" safeguard of the Sentry autofix quickstart for Claude Managed Agents in anthropics/claude-quickstarts.